People who keep their notes in an outliner-based, networked note-taking tool and want Claude to read, search and write in those notes have an option on claude.com if their tool is Roam Research. The Claude marketplace lists an integration that gives Claude direct access to whichever Roam graphs the user picks. That integration is called the Roam Research connector.